**We re-registered our OAuth app and got a different client ID. Can the existing vault credential be edited to match?**

It can't. On a Claude Managed Agents (beta) vault credential, `client_id` is one of four structural fields that lock once the credential is created. The others are `mcp_server_url`, `secret_name` and `token_endpoint`. Changing any of them means archiving the credential and creating a new one. Archiving purges the secret and frees the credential's key (`mcp_server_url` or `secret_name`) for the replacement.

Three things remain editable in place: the secret values, the `display_name`, and, for environment variable credentials only, `injection_location`, which controls whether the secret is substituted into request headers, the request body, or both. A new token under the same client ID is therefore an update, while a new client ID needs a new credential.